A developer on a recruiting platform has fetched a client's user profile (the Claude API record for one end customer) by ID and is searching the JSON for a field named "approved". Nothing matches, and the routing code needs a yes or no on whether Anthropic cleared the client to have its data left unstored.

Claude Platform expresses an end customer's approval for zero data retention (ZDR) as the status of the data retention exemption. The path is `programs.efs.features.data_retention_exemption.status`. For an end customer that Anthropic approved, the response looks like this:

```json
{
  "programs": {
    "efs": {
      "features": {
        "data_retention_exemption": {
          "status": "active"
        }
      }
    }
  }
}
```

The routing code should compare that value with `"active"`. A match means the client's requests can move to the workspace with ZDR, and any other result keeps them in the workspace with 30-day retention.